**tlog-tiles clients and the transparency log**

A tlog-tiles client that supports ECDSA note keys can compute inclusion and consistency proofs for the Access Transparency transparency log (beta) directly from hash tiles. Those tiles of Merkle tree hashes are the log's primary interface, and the proof endpoints exist as a convenience. A generic client requires a thin wrapper that adds the `x-api-key` and `anthropic-version` headers. With a parent-organization key, the wrapper also sends the `organization_id` parameter.